**Preselecting the 1M-context variant of a model in Claude Desktop**

An administrator may want the picker in Claude Desktop to default to a model's 1M-context variant. Since the release of 2026-07-14, v1.21459.0, managed configuration has offered a true-or-false flag for this on each model entry. The flag takes effect when the model carrying it is the default entry. It is called `prefer1m` and belongs to the entries of `inferenceModels`, so its full path is written `inferenceModels[].prefer1m`.